Paging through usage records works best when the results stay consistent from one page to the next. For that reason, anything from the last hour is held back from responses, and only data older than 1 hour is returned. This is how the Claude Code Analytics API handles freshness. Activity typically shows up within 1 hour of being completed, so a developer's commits made through Claude Code at 14:50 UTC are absent from a query sent at 15:00 UTC.